**If a user plugs in a headset mid-session, I believe the Zoom Video SDK for Web tells me something changed but sends no details with the event. True?**

True. The `device-change` event in the Zoom Video SDK for Web fires when a device is added or removed, and it has no payload. The other two media events do carry data. When a permission changes, `device-permission-change` delivers `{name, state}`. Network quality is reported by `network-quality-change`, whose payload `{level, type, userId}` includes a level, a type and a user ID.